The `claude_project_file_uploaded` activity, returned by the Claude Compliance API at `GET /v1/compliance/activities`, records that a file was uploaded to a Claude project. Two string fields identify the upload: `claude_file_id`, and `claude_project_id`, the tagged ID of the receiving project (for example "claude_proj_01HX..."). Three further fields are optional and nullable. They are `filename`, `inference_hooks_not_checked_reason`, and `purview_sensitivity_labels`, whose value is a `Found`, `NotApplicable`, `Unreadable` or `NotChecked` object.